**Q: I assumed the Render plugin in the Claude marketplace was only a wrapper around Render's MCP server. Is that all it ships with?**

No, the MCP server is one of five parts. The Render plugin's listing on claude.com says it bundles skills, an agent, slash commands, a hook that validates `render.yaml`, and the Render MCP server. That server comes preconfigured over OAuth, per the listing. The other four pieces (the skills, the agent, the slash commands and the `render.yaml` validation hook) are included alongside it. Together they make up a plugin whose stated purpose is deploying, debugging and monitoring applications on Render.